An Australian surf-forecast service turns wave data into short written reports with Claude in Amazon Bedrock. Its developer wrote a script that alternates calls between Sydney and Melbourne, wanting more than one region but not worldwide routing, and the script has become a chore to maintain.

An Amazon Bedrock inference profile does this job. It routes requests across multiple regions within one geography, and four geographies are offered: US, EU, JP and AU. The AU type is listed for `ap-southeast-2` (Sydney) and `ap-southeast-4` (Melbourne), the two regions that the script was juggling.

The profile sits between the other options. A global endpoint routes across all available regions, while a regional endpoint resolves to a single specified region. AWS's cross-region inference documentation explains inference profiles.